**Where Claude Code puts effort, format and task budget settings**

Effort, structured-output format and task budget settings each have a separate beta header in Claude Code, but they share one place in the request body. An LLM gateway needs to pass that body field along with its headers. Failures appear on Amazon Bedrock and Google Cloud's Agent Platform upstreams as a `400` that names the field, frequently with the text `Extra inputs are not permitted`. The shared field is called `output_config`.